Hermoso Social Scheduler, listed as a plugin in the Claude marketplace, reaches further than social networks such as Facebook and Instagram. It can also post to Google Business Profile, WordPress, Webflow, Wix, a Shopify blog, Slack, Discord and Whop. The listing attaches a condition to these eight destinations: they are available "where connected", meaning that the user has connected the account.